"If merging these agents breaks something, would our tests even catch it?" asks a reliability engineer at an online retailer. The plan template in Anthropic's single-agent-loop-kit, `skill/templates/PLAN.md`, answers with a "break map", a table recording which eval tasks would notice each of seven kinds of break:

```
| What could break | Tasks that would notice | Gap, and the task to add |
| --- | --- | --- |
| Dropped handoff | | |
| Lost rule | | |
| Shortcut | | |
| Wrong pick | | |
| Unwanted write | | |
| Lost thread | | |
| Unhappy path | | |
```

He fills the middle column with tasks from his eval. Where no task would notice, he writes "none", which the template treats as a gap to raise. The last column holds that gap and the task to add. The map sits in the Evals section, completed during step 1.